# Style guide: how tools in a Claude agent should fail

These conventions apply to hand-written tool loops built on `client.messages.create` in the Anthropic Python SDK. A *dispatcher* is the function that maps a tool name chosen by Claude to real code.

**Rule 1: report failures, don't crash on them.** Dates arrive malformed and calendar APIs refuse events. In such cases the loop returns a `tool_result` block containing the error message and `is_error: true`, which is how the Claude API marks a failed call.

**Rule 2: fail by raising.** The dispatcher never returns an error dict. An unrecognized tool name raises too:

```python
def run_tool(name, tool_input):
    if name == "create_calendar_event":
        if "attendees" in tool_input and len(tool_input["attendees"]) > 10:
            raise ValueError("Too many attendees (max 10)")
        return {"event_id": "evt_123", "status": "created",
                "title": tool_input["title"]}
    raise ValueError(f"Unknown tool: {name}")
```

The loop calls `run_tool` inside `try`, and its `except` branch is the place that adds `is_error`. An error that is merely returned would skip that branch and go out unflagged.

**Rule 3: state the constraint in the message.** Claude reads the text as well as the flag, and it has three ways forward: a retry with fixed input, a clarifying question to the user, or an explanation of what cannot be done. Specific text gives it something to work with.

*Example.* A user asks a `claude-opus-5-6` agent for a one-hour all-hands with 15 email addresses. The tool raises "Too many attendees (max 10)". The expected reply says that the calendar only allows 10 attendees per event, then offers to split the meeting into two sessions or to let the user name the 10 people to prioritize. The limit in that reply comes from the exception text.